# A command across versions: a timeline from the plugin-dev templates

The marketplace guide in the plugin-dev plugin's command-development skill (anthropics/claude-plugins-official) treats version compatibility for distributed Claude Code slash commands in two templates, one for version checking and one for deprecation warnings. The version numbers and the date below are the templates' illustrative values, arranged in order.

**v1.0.0.** The version-checking template's history records this as the initial release.

**v2.0.0.** The same history marks the entry "BREAKING: Changed argument order". In the separate deprecation template, v2.0.0 is the version in which `--old-flag` became deprecated.

**v2.1.0.** The history notes an added `--new-feature` flag, and this is the command's current version in the template. The guide recommends keeping such a record in an HTML comment inside the command: the command version, the required plugin version (here `>= 2.0.0`), the place where breaking changes are documented (here MIGRATION.md), and a version history with BREAKING changes marked. When run, the command detects the plugin version from plugin.json. If that version is below the minimum, it reports an incompatible plugin version, shows the required and current versions, tells the user to run `/plugin update plugin-name`, and exits.

**The deprecation period.** A user who passes `--old-flag` sees a warning that names the version of deprecation, the version of removal, the replacement `--new-flag`, and the migration guide at `/command migrate`. The warning includes both usages:

```
Old: /command --old-flag value
New: /command --new-flag value
```

The command then continues with the deprecated behavior, and it handles both flags throughout this period.

**v3.0.0.** The sample warning says that `--old-flag` will be removed in this version, with the estimate "est. June 2025".